**Why can't I find destructive operations among the tools in the TypeScript Managed Agents MCP server? Did they forget them?**

They were left out on purpose. The MCP server (TypeScript) × Claude Managed Agents quickstart in anthropics/claude-quickstarts deliberately does not expose destructive operations or secrets as tools. A table in the project's `skill.md` file lists what is excluded. The project's CLAUDE.md refers to that table in its instructions for adding a tool, so check it when you plan an extension in `src/managed-agents.ts` and `src/tools.ts` to see whether the operation you want is one of the deliberate omissions.